A business intelligence developer builds a pie chart showing who reaches a connected tool through a company-issued login and who uses a personal one. The slices refuse to match the total number of users: some days they overshoot it, and other days they fall short.

A pie is the wrong shape for this data. In the beta Get Connector Usage endpoint (`GET /v1/organizations/analytics/connectors`, Claude Enterprise plan, `read:analytics` scope), `managed_auth_distinct_user_count` and `individual_auth_distinct_user_count` are independent counts and do not form a partition. The first covers Enterprise Managed Auth, the organization-managed credential provisioned through the identity provider, and the second covers a user's own individual credential. Someone whose requests used both kinds that day counts in both fields. Someone whose requests used no stored credential counts in neither.

She switches to two side-by-side bars and takes the overall figure from `distinct_user_count`, without deriving either field by subtracting the other.